# Draft answers for a vendor questionnaire: Enterprise Frontier Safeguards

A procurement form asks short questions about each service an organization uses. The answers below apply to a Claude Platform workspace with Enterprise Frontier Safeguards (EFS) enabled. EFS is a beta offering that gives eligible organizations Zero Data Retention (ZDR) with Claude's most capable models.

| Form field | Answer |
|---|---|
| Release status | Beta. |
| Governing contract | The organization's agreement with Anthropic. Examples are the Internal use only terms, the Commercial Terms of Service and the Service Specific Terms. |
| Is customer data used to train models? | Not without explicit permission. Absent that permission, Anthropic does not train Claude models on enterprise data. |
| Does the vendor retain prompts and responses? | Not for Messages API requests in the EFS workspace, and this holds for any model called there. See the exclusion in the next row. |
| Exclusions from the retention answer | Anything a Claude Platform feature stores for its own use. Examples are code execution containers, Files API uploads, Batch API results and Claude Managed Agents sessions. |
| HIPAA eligibility | None. EFS is not a HIPAA-eligible service. |
| Covered by a Business Associate Agreement (BAA)? | No. |

Two rows need care when the answers are shortened. The retention answer is incomplete without its exclusion, because the exclusion applies even when the feature is used within a Messages API request. A request can be covered by EFS while the code execution container it used is not.

The HIPAA rows also carry an operating rule. An organization that already has a BAA with Anthropic gains no coverage for EFS from it, and protected health information (PHI) must not be sent to a workspace that uses EFS.